To check whether a Claude model accepts the setting that steers its thinking, look for a default value in Anthropic's model comparison tables. A missing value signals that the model lacks support, while a listed one is what the Claude API applies by default. The legacy model Claude Opus 4.6 shows `high`, which confirms both its support and its starting level. The setting in question is the effort parameter.